**Is there actual data on single-model versus multi-agent setups for Claude apps, or is it all opinion?**

There are measurements, and they point one way. On representative benchmark evals, one strong model at the right effort level beat every multi-model team shape in every measured comparison. The comparison was made on the cost-score plane, which plots what a configuration costs against the eval score it earns, so price and quality were judged together. The effort setting is part of that result: the winner was a strong model with its effort chosen well. Use the finding to anticipate what you are likely to see on the Claude API, and then re-measure on your own app's eval, because the results come from benchmark evals and not from your workload.